To have calendar attendees read and Salesforce contacts looked up at the same time, without switching tabs, put both applications where Claude can reach them together. Drag the Google Calendar tab and the Salesforce tab into one group, and a highlight shows which tabs are accessible to Claude. This is Claude's tab group, the setup used for cross-app workflows in Claude in Chrome, the extension for paid plan users.